A nonprofit's program director has thirty minutes booked with a lawyer about a proposed grant writer and worries about spending them on the wrong questions. The attorney brief in the `worker-classification` skill, found in the employment-legal plugin of Anthropic's claude-for-legal repository, closes with questions to raise. Claude provides this brief when a Non-lawyer user has not yet reviewed the classification with an attorney.

The suggested questions are three. First, is independent-contractor (IC) status viable here? Second, would restructuring through an agency or a vendor remove the risk? In the skill's terms, an agency temp is on the staffing agency's payroll, and a vendor engagement is company-to-company with the worker employed by the vendor entity. Third, what contract terms are needed to support the classification? The director can carry those three into the meeting.